**`claude-agent-sdk` 0.2.140 and error-result exits**

Version 0.2.140 of `claude-agent-sdk`, the Python Claude Agent SDK package, is the dividing line for how error-result exits are raised. An error-result exit is one where the Claude Code CLI reports an error result before its process ends. Before 0.2.140, the SDK raised these exits as a plain `Exception` rather than a `ResultError`, so an `except ResultError` clause applies to them only from that version onward.